**What URL do I test to prove the whole tunnel path works, and where should the call come from?**

The call should come from Anthropic's side. For MCP tunnels on Claude Platform (research preview) deployed with Docker Compose, end-to-end verification means calling one of your upstream MCP servers (the servers listed under `routes` in the proxy config) through the tunnel. You use a tunneled server by attaching it to a Managed Agent or the Messages API.

If you deployed the sample MCP server, the proxy config has the route `echo: http://hello-mcp:9000`, and the routed URL is:

```
https://echo.<your-tunnel-domain>/mcp
```

Replace `<your-tunnel-domain>` with your tunnel's domain, which has the form `abcd1234.tunnel.anthropic.com`.